**Lab exercise: which Claude models accept the highest effort level on long inputs?**

*Goal.* Using the Python SDK for the Claude API, produce the IDs of all models that meet two conditions: they support `effort: max`, and their context window holds 200,000 tokens or more. Assume that `client` is an SDK client that is already configured.

*Rule.* Do not copy the answer from a saved table of models. The question of which models support a feature, whether that feature is effort, thinking or structured outputs, has a live answer in the Claude Models API. List the models and inspect the `capabilities` of each.

*Hints.*

1. `capabilities` is a typed object, and it can be `None`.
2. The flag for the top effort level is `capabilities.effort.max.supported`.
3. The context window is in `max_input_tokens`.

*Solution.*

```python
matches = [
    m.id for m in client.models.list()
    if m.capabilities
    and m.capabilities.effort.max.supported
    and (m.max_input_tokens or 0) >= 200_000
]
```

*Discussion.* The loop runs over the object that `client.models.list()` returns, with no `.data` in between. That page object auto-paginates while it is iterated, so the comprehension covers all models, and `.data` should not be used for this kind of filter. The `or 0` in the size test means that an empty value is compared as zero and the model is left out.

*Extensions.* Replace `max` with `low`, `medium` or `high` to test another effort level, since each sits under `capabilities.effort` and has its own `supported` flag. Then swap the effort test for `m.capabilities.thinking.types.adaptive.supported` to find large-context models with adaptive thinking. Students who work in TypeScript will find the same method names in that SDK, and its list also paginates automatically during iteration.